`idle` is the status a new Claude Managed Agents session receives when its create request carries no `initial_events`, the optional array of events sent at creation. An empty array is treated exactly like a missing field. The session is registered, but the agent does no work yet. Its sandbox, the isolated container where the agent's tools execute, is provisioned when the session first needs it. A session in `idle` waits for input such as a `user.message` event.